# How to read and answer a crm-autopilot cleanup review

The crm-autopilot skill in Anthropic's Small Business plugin can audit one HubSpot deal on request. The guidance below follows the skill's worked example, which uses a fictional deal named "Acme Q2 Expansion."

**Know where the review falls.** The cleanup path has six steps. By the time a review list appears, the skill has identified the intent, gathered context, resolved the deal and contacts, and walked the cleanup checklist. The fifth step is an approval gate, where it waits. Executing the approved items comes sixth, and a report of the writes follows.

**Read each proposed field change as current → proposed.** The old and new values sit side by side under the name of the HubSpot property, where `hs_next_step` holds the next step and `closedate` the close date:

```
hs_next_step: "send pricing" → "wait for legal review sign-off."
closedate: May 15 → June 15.
```

**Check the cited evidence.** Each proposal points to the email or meeting behind it. Both changes above rest on an Apr 18 email from the deal's contact Sarah Lin.

**Expect some items to carry no proposal.** The deal stage, "Proposal Sent," is marked "Flag only — no change." The customer had said signing would come only after a legal review, nothing indicated stage movement, and the stage was therefore described as consistent with reality.

**Approve all items or a subset.** In the example, items 1, 2, 4 and 6 are up for approval and the user accepts all but item 4, the close-date change. The skill honors that exact selection: it writes the other three items and leaves `closedate` at May 15.